A call to the `bash_20250124` tool has three possible paths in Anthropic's orchestration mode example (Claude API, Python SDK, `claude-opus-5-6`). When the input's `restart` is true, that check wins, and the reply is "Shell restarted." with no error. When `command` is absent, empty or not a string, the reply is an error:

```python
command = block.input.get("command")
if not isinstance(command, str) or not command:
    return "bash error: no command was provided.", True
```

Any other input has its command executed locally. Here `block` is the tool call, and the function making these decisions is `handle_bash_block`.